**A user might come back to a paused threaded turn many hours later. My database row has only the token and the message ID. Enough?**

That row is missing what you need for a late resume. When you combine Claude API message threads with Resumable Messages (beta), the thread stores the complete blocks on the server and your application holds the resumption token. The two have very different lifetimes: a thread's server storage expires long before the token does.

So a returning user can have a valid token for a thread whose storage is gone. Save the conversation and the complete blocks on your side as well. With those, you can resume by sending the full conversation, in a new thread or without `thread`, including `system`, `tools`, the same token and the same beta headers.